**Taking a custom tool demo to production**

A demo that listens to a Claude Managed Agents (beta) stream and reacts only to `agent.custom_tool_use` events needs more work before real use. Should the stream drop or the process restart, nothing in it recovers. Should a built-in tool or an MCP tool ask for confirmation, nothing in it replies. Reconnection can be solved in two ways: implement it in your own code, or, if you work in Python, TypeScript, or Go, consider the SDK feature that reconnects on your behalf, the tool runners.